A 400 on a Claude Managed Agents request that combines `packages` with `limited` networking points to a missing flag. The failure happens even when the registry's hostname already appears in `allowed_hosts`, because listing the registry there is not enough. The fix is to permit package registries (PyPI, npm and the like) through their dedicated switch, which is `false` until set. That switch is `allow_package_managers` in the environment's `networking` block:

```json
{
  "networking": {
    "type": "limited",
    "allow_package_managers": true
  }
}
```